Approving every tool call by hand and letting every call run unchecked are not the only options in Claude Managed Agents (beta). You can have the server determine the outcome, which is one of three: the call is allowed, it is denied, or the question comes to you. These checks carry no charge when Claude Managed Agents is hosted by Anthropic. The permission policy with this behavior is the one to use for most tools, and it is called `auto`. It doesn't guarantee human approval, which is the job of `always_ask`.